Before approving a trial of a quicker model, a cloud finance lead needed two things from her engineers in December 2024: where it ran and what it cost. The model was the faster version of Claude 3.5 Haiku in Amazon Bedrock, which uses latency-optimized inference and is powered by AWS Trainium2.

At its launch on December 3, 2024, Anthropic said this version was available in the US East (Ohio) Region via cross-region inference. It was offered at $1 per million input tokens and $5 per million output tokens. A trial that sent 10 million input tokens and received 2 million output tokens would therefore have cost $10 plus $10, or $20. Those rates applied to the Trainium2-powered version, which was in public preview at the time. Standard Claude 3.5 Haiku had its own lower price.